**Q: Claude Mythos 5.2 + Claude Platform on AWS + system message mid-chat. Supported?**

No. Mid-conversation system messages, which add a system instruction partway through a conversation without editing the top-level `system` field, have no Claude Mythos model listed for Claude Platform on AWS. That holds for both the Messages API and Managed Agents on that platform.

Ten models are supported there: Claude Fable 5.2, Claude Fable 5.1, Claude Fable 5, Claude Opus 5.6, Claude Opus 5.5, Claude Opus 5, Claude Opus 4.8, Claude Sonnet 5.6, Claude Sonnet 5.5 and Claude Haiku 5.5. Move to one of those to use the feature. On a model without support, keep your instructions in the top-level `system` field.